A role that can delete objects but never remove or list their versions sits among Anthropic's roles on an Enterprise Frontier Safeguards (EFS) customer-held S3 bucket. It lacks `s3:DeleteObjectVersion` and `s3:ListBucketVersions`, so its `s3:DeleteObject` only soft-deletes. It also gets and puts objects, aborts multipart uploads and lists their parts in `slab/`, `media/` and `slab-manifest/`, and in those folders beneath `safeguards-data/`. Bucket configuration reads and S3-only use of `kms:GenerateDataKey` and `kms:Decrypt` are included. So is `s3:ListBucketMultipartUploads`, uncalled when the file was written but present to spare a later update. The policy is `anthropic-maintenance`.